The Kubernetes and MicroVM drivers of NVIDIA OpenShell cannot run the claude-quickstarts self-hosted sandbox demo for Claude Managed Agents without changes to the demo, which uses the Docker driver. Both drivers take `/sandbox` as the working directory and do not use the `WORKDIR` set in the image. There is also a difference in where the image comes from: a cluster pulls it from a registry.